**What version 0.1.0 of the Claude Agent SDK for TypeScript changed**

Version 0.1.0 of the Claude Agent SDK for TypeScript moved control of an agent's configuration from implicit defaults into the developer's code. Four changes in that release show the shift.

The first concerned the system prompt. Two earlier fields, `customSystemPrompt` and `appendSystemPrompt`, were merged into one field named `systemPrompt`. The release also stopped including the Claude Code system prompt by default. That gave developers full control over agent behavior, and an application that wanted the Claude Code system prompt had to set it explicitly.

Filesystem configuration was the second. Settings files (`settings.json` and `CLAUDE.md`), slash commands and subagents were no longer loaded automatically, so that an SDK application would behave predictably whatever local configuration was present. A new field, `settingSources`, let the developer name the locations to load:

```ts
settingSources: ["user", "project", "local"]
```

This fine-grained choice improved isolation for CI/CD, testing and production deployments.

Third, subagents gained a home in code. The `agents` option allowed them to be defined inline, which enabled dynamic agent creation with no filesystem dependencies. This paired naturally with the second change, since subagents on disk were no longer picked up by default. A later release, 0.2.10, extended custom agent definitions with two more configuration options, `skills` and `maxTurns`.

Session forking was the fourth. Resuming a session with the new `forkSession` option branched the conversation, so that different approaches could be explored from the same starting point.